Faced with a stack of legal documents, a researcher often wants the key information drawn out and the research finished sooner. Summaries produced by Claude are a way to reach both goals. A developer building that capability can learn how to summarize legal documents with Claude from the use-case guide that Anthropic calls "Legal summarization."